**Where's the Claude staging environment for connector testing?**

I've integrated with plenty of platforms and there's usually a sandbox. I can't find one for my MCP server.

**Answer:** An MCP (Model Context Protocol) server built for Claude is tested against the real Claude client, not a staging environment. Testing covers four activities:

* adding the server to Claude as a custom connector, which means entering its URL
* validating auth flows with the MCP Inspector, a tool that works outside Claude
* tunneling a local server
* preparing a test account for Verified review

Anthropic's guide "Test your connector" walks through all four. To connect and debug from the command line, use the Claude Code MCP quickstart.